A security operations analyst wants alerts from his company's Claude-based product to arrive in the same console as his other alerts, and he asks who can open the underlying conversations.

In Anthropic's Enterprise Frontier Safeguards (EFS), automated safety monitoring creates a Safety Case when it finds a risk. The customer or the building company reviews it, depending on the implementation. Customers who manage the storage access cases from their cloud storage. The building company can read them through an API (where supported) or, if it manages the storage, from its cloud storage. Safety Cases can also be integrated with security information and event management systems, which covers the analyst's console.

Access to content is narrower. Only the team that manages the storage can access flagged inputs and outputs, and no one at Anthropic or the cloud provider sees inputs and outputs.